Per-case auditing by LLM is a way to check an eval suite built for a Claude API application when the set runs beyond a few hundred items. Each isolated model call examines exactly one case and receives three inputs: the case's prompt, its reference (gold) answer, and a description of how the grader decides pass or fail. The audit prompt fills them into labeled slots, whose names can be adapted to the eval's schema:

```
PROMPT:
{prompt}

REFERENCE ANSWER:
{gold}

GRADER BEHAVIOUR:
{grader_description}
```

The auditor is also told to be conservative and to raise a flag only when reasonably confident.